# Reference: four labels for replayed thinking blocks on the Claude API

Preserved thinking means that `thinking` blocks from earlier turns are sent back in `messages` so the model can use them again. When a block does not pass, the response labels the cause, and each label points to a different part of the client.

**`model_binding_mismatch`: look at model routing.** The model serving the request cannot read blocks from the model that produced this one. The entry requires the preserved-thinking beta header and has the form `{"type": "thinking_dropped", "reason": "model_binding_mismatch", "path": ...}`. The diagnosis header does not appear for these drops, since it serves only the prefix check.

**`organization_binding_mismatch`: look at account routing.** Thinking from Claude Sonnet 5.5 is usable only by the producing account or an account linked to it. A block sent by any other account is removed before the model sees it, and the request still succeeds. Blocks from earlier models carry no such restriction. The Claude API and Google Cloud Vertex AI report the drop as `{"type": "thinking_dropped", "reason": "organization_binding_mismatch", "path": ...}` when the beta header is present, and nothing is reported without the header. `prefix_mismatch_behavior` does not influence this case, because no history was edited.

**`prefix_binding_mismatch`: look at history edits.** The prefix check found that the conversation before the block had changed, and `prefix_mismatch_behavior` was `"drop_block"`.

**`thinking_mismatch_allowed`: also a history edit.** This entry appears when `prefix_mismatch_behavior` is left unset. With `"error"`, the same edit yields a 400 instead.

The three edit outcomes are the same on Claude Fable 5.1, on Claude Opus 5.5 (observed 2026-09-23) and on Claude Sonnet 5.5 (observed 2026-09-29), which all run the same prefix check.